Lena by Extuitive, a Claude marketplace plugin for Facebook and Instagram advertisers, reads performance figures live from Meta Insights. Its listing names six metrics: spend, ROAS (return on ad spend), CPA (cost per acquisition), CTR (click-through rate), conversions and purchase value. They can be read at four levels: account, campaign, ad set or ad. The available breakdowns are age, gender, country, placement, device, hour and dynamic creative asset.